**Writing path separators on Windows**

Windows users who start the Ruby client from the Model Context Protocol (MCP) "Build an MCP client" tutorial need to watch how they separate folder names in the server script's location. Doubling each backslash to escape it is one accepted style:

```bash
bundle exec ruby client.rb C:\\projects\\mcp-server\\weather.rb
```

The other accepted style swaps the backslashes for forward slashes, giving `C:/projects/mcp-server/weather.rb` as the argument to `client.rb`.